Before a new matter is opened in the ip-legal plugin from Anthropic's claude-for-legal repository, its proposed name is checked against both current and archived matters. The matter-workspace skill directs Claude, on `new <slug>`, to look in `matters/<slug>/` and in `matters/_archived/<slug>/`, and to request another name from the user when it finds a match. That name, written in lowercase with hyphens like `zenith-dmca`, is what the skill calls a slug.